**Two changes to `web_fetch` since Managed Agents 0.18.0**

`web_fetch` behaves differently on self-hosted Claude Managed Agents 0.20.0 than it did on 0.18.0. First, the tool fetches only URLs that come from certain sources and refuses the others. A URL that arrives from elsewhere, such as a system prompt, should be sent in a user message. Second, every call makes an extra model request, and your inference provider bills for it, so each fetch costs more than before.